OpenTelemetry (OTel) export in Claude Code lets an organization track Claude Code usage, costs, and tool activity by sending telemetry data out of the tool. Each kind of signal travels its own way. Metrics leave as time series data over the standard metrics protocol. Events use the logs/events protocol. Distributed traces are a third signal, and exporting them is optional.